# Case study: a programming tutor that remembers its students

A coding school built a tutor on the Claude API with `claude-opus-5-6`. The tutor had four jobs: run each student's test suite, repair broken files, chart progress data, and recall what a student struggled with last week. No new schema was needed for any of them, which led the team to assume at first that no execution code was needed either.

That assumption held for one job only. Charting went to the code execution tool, which runs Python and Bash code in a sandboxed container to analyze data and generate files. It is a server tool, so Anthropic's infrastructure does the running and the school wrote no handler.

The other three jobs used Anthropic-schema client tools. Anthropic publishes the schemas for these and trains Claude on them, which spared the team the authoring work that a self-defined tool requires. Execution was not spared, since every client tool, self-defined or Anthropic-schema, is run by the application.

- **Running tests** used the bash tool, which executes shell commands in a persistent session that maintains state.
- **Repairing code** used the text editor tool, which views and modifies text files for debugging, fixing, and improving code.
- **Recalling earlier lessons** used the memory tool, which saves and retrieves information across conversations in files under the school's control.

For each of these, the school's service received Claude's `tool_use` block, carried out the operation, and returned a `tool_result` block. The final build contained three handlers.

Computer use and browser use, the two remaining Anthropic-schema client tools, were left out because the tutor never needed a desktop or a webpage. A planned gradebook lookup will be a tool the school defines, so it will need both a schema and a handler.